**Q: We have a telemetry destination that covers all workspaces, but when I filter the Claude API list by a workspace ID, it doesn't show up. How can an "all" destination not match?**

Check whether the ID you sent really belongs to one of your organization's workspaces. In the `workspace_ids[]` filter of List Telemetry Destinations (`GET /v1/organizations/telemetry_destinations`), an ID that isn't the ID of one of the organization's workspaces matches no destination at all. That includes destinations whose `workspaces.type` is `all`.

For a real workspace of yours, a destination with `workspaces.type` set to `all` does count as covering it. A mistyped `wrkspc_...` ID, or one taken from a different organization, won't bring that destination back.